**Q: Cowork cloud transcripts are kept for 6 years, right?**

That's the number I remember for the Compliance API, but a few remote sessions vanished long before then.

**A:** The 6-year default belongs to local session transcripts, from sessions on users' machines. Remote session transcripts, such as Cowork in the cloud, have no default retention period. They can be deleted along with the thing that started them.

Cloud sessions that Claude starts from a chat are deleted with the chat. That includes the case where your organization's custom conversation retention period deletes the chat. Deleting a scheduled task likewise deletes the sessions that its runs started.

Either event could explain your missing sessions. The remote session endpoints don't return a deleted session, and its transcript can't be recovered through the Compliance API.